Novelists on a manuscript platform like to think aloud: "maybe chapter three drags." The platform's assistant, built on Claude Opus 5.6 through the Claude API, can edit chapter files, and the developer wants it to discuss such musings and leave the text alone until asked.

How readily Claude's latest models take action can be steered by prompt. This one makes Claude more hesitant by default and less prone to starting an implementation immediately:

```text
<do_not_act_before_instructions>
Do not jump into implementation or change files unless clearly instructed to make
changes. When the user's intent is ambiguous, default to providing information, doing
research, and providing recommendations rather than taking action. Only proceed with
edits, modifications, or implementations when the user explicitly requests them.
</do_not_act_before_instructions>
```

Under this instruction, an ambiguous comment about pacing calls for information, research, and recommendations. Edits wait for an explicit request, such as "Cut the second scene of chapter three."